Skill-creator's March 2026 enhancements were designed around who actually writes Agent Skills. Anthropic said that since launching Agent Skills the previous October, it had noticed that most authors are subject matter experts, not engineers. These authors know their workflows but lack tools to tell whether a skill still works with a new model, whether it triggers when it should, or whether an edit improved it. The enhancements were meant to bring testing, benchmarking and iterative improvement to skill authoring without requiring anyone to write code.